Kwame is a freelance illustrator who spoke candidly in an Anthropic Interviewer session. A week later he wonders whether anything he said might appear in a public report.

It might, in certain forms. The Supplemental Anthropic Interviewer Privacy Policy, which applies to people who take part in Anthropic research studies, surveys, or interviews, states that Anthropic may publish or otherwise make available findings and responses from its research that are aggregated, de-identified, or anonymized. Two points matter for Kwame. The wording covers responses as well as findings, so publication is not limited to summary conclusions. And the research in question includes research into how Anthropic's Services are used and AI safety research.